Some Claude API requests may need different HTTP settings from the rest, for instance a different proxy. The Anthropic Python SDK doesn't limit you to the HTTP client chosen in the `Anthropic` constructor, because per-request customization is available too. Build a `DefaultHttpxClient` (imported from `anthropic`) with the settings you want, and pass it as `http_client` to `client.with_options()`.

```python
client.with_options(
    http_client=DefaultHttpxClient(proxy="http://my.test.proxy.example.com")
)
```